**Model policy and `CLAUDE_CODE_AUTO_MODE_MODEL`**

A model policy can exclude models from use in Claude Code, and that includes the model you set in `CLAUDE_CODE_AUTO_MODE_MODEL` (v2.1.302 or later) to act as the auto mode classifier. When the policy excludes your model, the default classifier model reviews your actions in its place. To get your own choice to apply, set the variable to a model that the policy allows.